**`pendingAuth` from `mcpdo connect`**

`pendingAuth: true` is what `mcpdo connect` returns, along with an `authUrl` and exit code `0`, when a browser sign-in is needed, neither stdin nor stderr is a TTY, and `MCP_AUTO_OPEN_ENABLED` is not forced on. The command exits immediately. Relay the `authUrl` to whoever will sign in. After they do, the next real command against the connection finishes it, and `connections/list` reports `pendingAuthSignedIn` in the meantime. Don't reconnect to fix a pending sign-in. `mcpdo` is the experimental MCP Inspector connection client.